Refreshing is the action for a linked cloud account (one that you've proved to Anthropic you administer) on which you later set up Claude Platform on AWS or Claude Models on Google Cloud (Anthropic managed). It does two things: the account is verified again, and the account's new Claude Platform organization is linked to yours. You can't undo that link yourself. Check for reasons to wait before you refresh, just as you would before linking an account.